# Worked Example: Botanical Garden for a Farm-to-Table Presentation

Suppose a presenter is preparing slides about a farm-to-table menu and is looking at the theme-factory skill in Anthropic's anthropics/skills GitHub repository. The skill includes a theme named Botanical Garden, and its file can be read against the project step by step.

**Step 1: check the recommended uses.** Botanical Garden is listed as best used for garden centers, food presentations, farm-to-table content, botanical brands and natural products. The menu slides fall under two of those five entries, since they are both a food presentation and farm-to-table content.

**Step 2: read the palette.** The theme file gives its four colors in this form:

```
- **Fern Green**: `#4a7c59` - Rich natural green
- **Marigold**: `#f9a620` - Bright floral accent
- **Terracotta**: `#b7472a` - Earthy warm tone
- **Cream**: `#f5f3ed` - Soft neutral backgrounds
```

**Step 3: match colors to needs.** For slide backgrounds, the presenter turns to Cream, `#f5f3ed`, the color that the theme describes as soft neutral backgrounds. For an accent, the match is Marigold, `#f9a620`, described as a bright floral accent. That leaves the rich natural green of Fern Green, `#4a7c59`, and the earthy warm tone of Terracotta, `#b7472a`. Their descriptions state a quality and do not assign a slide element, so the file does not say where on a slide they go.

**Step 4: set the type.** Slide headers take DejaVu Serif Bold and the body text takes DejaVu Sans, the two fonts that Botanical Garden specifies.